Timebase Historian is a plugin listed in the Claude marketplace on claude.com. Its listing describes Timebase Historian as "a time series historian built for easy adoption, fast industrial data ingestion, and millisecond queries." The three qualities in that description are the listing's own claims about the product. The plugin's skills work with the Historian's datasets, tags and process history, and the listing page offers an "Add to Claude" link.